**Confirming that a newly shipped tool reached the agent**

Yuki develops an MCP (Model Context Protocol) server for a warehouse system and has just added one tool and retired another. To check that her TypeScript Agent SDK agent picked up the change, she saves tool names to a text file before and after and runs a diff.

The output of the `RefreshMcpTools` tool already contains that diff. `RefreshMcpToolsOutput` is an array in which every entry names its `server` and has a `status`. Four more fields are optional: `toolCount`, the number of tools now available from that server; `added` and `removed`, the tool names that this refresh added or removed; and `error`, the reason the refresh failed or the server was unavailable.

```typescript
function summarize(out: RefreshMcpToolsOutput) {
  for (const s of out) {
    console.log(s.server, s.status, "tools:", s.toolCount);
    console.log("added", s.added ?? [], "removed", s.removed ?? []);
    if (s.error) console.log("reason:", s.error);
  }
}
```